Before acting on a bug, the coding agent in the AWS re:Invent 2025 demo writes out four items with the Think tool, its step for written analysis. The items are the expected behavior, the actual behavior, a hypothesis listing possible root causes, and a debug strategy made of investigation steps. The analysis opens with the line "I'm encountering [specific issue]. Let me analyze:". This is "Stop and Analyze (Use Think Tool)", the first step of the seven in `prompts/DEBUGGING_GUIDE.md` of the archived anthropics/riv2025-long-horizon-coding-agent-demo repository.